**Q: In Claude Code's screen reader mode I sometimes hear "error" and sometimes "tool error". Are they the same thing? What other alerts should I listen for?**

They are different. `tool error:` means a tool failed, while `error:` marks an error in the conversation itself, such as a failed API request. Screen reader mode, Claude Code's opt-in plain-text interface, uses three more labels for problems, prompts and summaries. `warning:` introduces a warning from Claude Code, such as a switch to a fallback model. `Permission Required:` means a permission prompt is waiting for your answer. `Cost:` introduces the session cost summary printed when Claude Code exits, and it appears only if your account shows costs. Costs are announced at exit, not per turn. All of these labels can be searched in your terminal's scrollback.